**Questions and answers: getting Claude Code to the iOS Simulator**

*The iOS Simulator pane is a public beta feature of Claude Code Desktop on macOS that streams a simulated device's screen beside the conversation.*

**The pane reports that it found no simulators. Is Xcode missing?**
No. That message appears when Xcode is installed but has no iOS simulators to list. The pane lays out the setup steps and ticks each one off when it finishes.

**Can I install the simulators without following those on-screen steps?**
Yes. Download the iOS simulator runtime from Xcode's settings, or get it from the command line:

```bash
xcodebuild -downloadPlatform iOS
```

**An Owner in my organization turned simulators off. How do I get the pane back?**
Ask the Owner to turn the **Mobile simulators** toggle on again. After that, quit Claude Desktop and reopen it.

**Does the pane depend on computer use?**
It doesn't. In the desktop app, Claude controls the simulator directly, which leaves your screen free for other work.

**Then what is computer use for in Claude Code Desktop?**
There it supplies screen control for apps that have no dedicated pane.

**I work in the terminal. How does the Claude Code CLI get to the iOS Simulator?**
The CLI goes through computer use. The feature therefore plays a different part on each surface: the CLI uses it to reach the iOS Simulator, while the desktop app has the pane for that job and uses computer use for apps without one.